`pg_catalog.pg_statio_user_tables` is the relation that the `/explore-data` skill of Anthropic's Data Analyst plugin reads to report table sizes in PostgreSQL. The query selects `relname` alongside `pg_size_pretty(pg_total_relation_size(relid))` and sorts on `pg_total_relation_size(relid)` in descending order, so the largest tables appear first. The skill offers it as a schema discovery pattern for a connected data warehouse.

```sql
SELECT relname, pg_size_pretty(pg_total_relation_size(relid))
FROM pg_catalog.pg_statio_user_tables
ORDER BY pg_total_relation_size(relid) DESC;
```